**Creating and maintaining address books in Zoom Contact Center**

Setting up a new address book in Zoom Contact Center needs `contact_center:write:address_book:admin`. Once it exists, reading it needs `contact_center:read:address_book:admin`, editing it needs `contact_center:update:address_book:admin`, and removing it needs `contact_center:delete:address_book:admin`. Enumerating address books is a separate scope, `contact_center:read:list_address_books:admin`. The Zoom plugin in Anthropic's knowledge-work-plugins repository gives these pairings in the Address Books table of its granular OAuth scopes reference.